**New to hooks in Claude Code. I get `/bin/sh: /path/to/hook.sh: No such file or directory`. Did my hook run at all?**

It didn't. When the shell reports `No such file or directory` for your script's path, the hook never ran. Check the script path in the hook's configuration and correct it.

This matters most for hooks that enforce a policy, since a hook that can't start normally lets the action proceed. The first time such a hook runs, watch for the `hook failed` notice. To have Claude Code block the action when the hook can't start, set `onFailure: "block"` on it. For command hooks, that field requires Claude Code v2.1.295 or later.